**Claude Code and Claude Cowork compared, as offered to government agencies**

Both products entered public beta in Claude for Government Desktop on July 7, 2026. They differ in the work that Anthropic describes for them and in the people it names as users.

| | Claude Code | Claude Cowork |
|---|---|---|
| Users named by Anthropic | Public sector teams | Agency staff |
| What it works on | The software systems that underpin public services | Files on the desktop, directly |
| Work described | Building and modernizing those systems | Memo creation, RFP (request for proposals) reviews, casework and decks, delegated to Claude |

By Anthropic's description, a team that is modernizing a system behind a public service would turn to Claude Code. A staff member with an RFP to review or a deck to prepare would hand the task to Claude in Claude Cowork.

Anthropic describes the administrative controls for Claude for Government as a whole and doesn't divide them between the two products. One of them is layered configuration, which sets defaults for sub-agencies. The defaults include what Claude can connect to, which features are available, and instructions that guide how Claude interacts with users.

Usage tracking is another such control. Administrators can follow usage in the admin console by user and by model, and they receive automatic burndown alerts as a warning before the balance runs low.